**Porting notes: rewriting a Claude Platform on AWS utility from Python into another SDK language**

A small Python utility authenticates to Claude Platform on AWS with an API key and sets its region in the constructor:

```python
from anthropic import AnthropicAWS

key = "..."  # value copied from the AWS Console
client = AnthropicAWS(api_key=key, aws_region="us-west-2")
```

Both options exist in the other SDKs under different spellings.

| Language | API key option | Region option |
| --- | --- | --- |
| Python | `api_key` | `aws_region` |
| TypeScript | `apiKey` | `awsRegion` |
| PHP | `apiKey` | `awsRegion` |
| Go | `APIKey` | `AWSRegion` |
| Java | `.apiKey()` | `.region()` |
| C# | `AwsClientOptions.ApiKey` | `AwsClientOptions.AwsRegion` |
| Rust | `Auth::ApiKey` | `.region()` |

A port can avoid the renaming by using the environment. `ANTHROPIC_AWS_API_KEY` carries the key, `AWS_REGION` carries the region, and `ANTHROPIC_AWS_WORKSPACE_ID` holds the workspace ID, for instance `wrkspc_01AbCdEf23GhIj`. SDK clients read the workspace ID and region variables automatically.

Two values deserve a check during the rewrite. The region should be the one that the workspace belongs to, because a workspace is bound to a single AWS region, which can be any AWS commercial region. The key must originate in the AWS Console, on the **Claude Platform on AWS → API keys** page, where **Generate a key** produces a value to copy. A first-party API key from the standard Claude Console at platform.claude.com does not work with this endpoint in any language.